**Outside-network test for Claude for Government connection resets**

The outside-network test helps locate a connection reset (`ERR_CONNECTION_RESET` in Chrome, `PR_CONNECT_RESET_ERROR` in Firefox) that another browser on the same computer doesn't avoid. Open the Claude for Government address from outside the agency network, for example on a phone using cellular data. If a web page loads, have the network team allow the host in that address along with the other hosts required for network access. If the phone fails too, or the team finds no block, contact your Anthropic representative with the address, the time and time zone of the error, and your network's public IP addresses.